Working out whose Claude account sits behind an unnamed row takes two tabs of an OAuth app in the Claude Console, opened with the Admin role. In the beta for signing in with Claude, **Linked customers** on **Overview** covers all active connection types and shows sign-in connections as `individual`, without names. A second tab pairs a **Connection ID**, where one exists, with the user's `sub` under **Identity** when the `openid` scope applies, but only for the past 28 days of sign-ins. That tab is **User events**.